**Billing refusals and external key webhooks in the Anthropic C# SDK**

Billing and key-health features reached the Anthropic C# SDK together on 2026-11-17. Webhook events were added for external key failure and recovery, and linked billing refusals received their own error codes. Messages gained the error code `contract_spend_limit_reached`, and `user_profile_billing_not_authorized` was added as well. The release, numbered 13.10.0, also brought a new request parameter with beta support only, named `billing_policy`.